Sticky notes on a wall are how a bike-repair booking assistant's team has tracked its speed ideas, and each note is binned when an idea is skipped. The assistant runs on the Claude API, and the wall now shows only what was actually tested.

When many latency changes are weighed on an eval in a measured search, the report's "what was tried" part is the options table, and it is wider than that wall. A lever is any change that might cut waiting time, such as caching or a different effort setting. Every lever that was looked at gets one row, including levers that never ran. Those rows take the status "not tried" with a reason, for example "doesn't apply here" or "out of budget". Tested levers are marked kept, dropped or can't tell. A skipped idea therefore stays on record next to the measured ones.